A rise in human interview pass rates from 10% to 50% helped one company cut its recruitment costs by more than 80% and improve the quality of its candidates. The company was Deel, where 85% of candidates had used AI on take-home tests. Anthropic's case study credits the change to the Claude-powered AI interviewer from recruiting company micro1.